"The machine is installed the other way" is how an embedding application should read the `wfp_loopback_mismatch` error on Windows; the error does not signal a broken install. An application that exposes `network.allowLocalBinding` to its users should also state, at the place the option appears, that two applications needing different values cannot use the same machine. This guidance comes from the README of Anthropic Sandbox Runtime (srt), covering its alpha Windows support.